**Why Cowork can't open `~/.ssh`**

Connecting a folder to a Cowork session doesn't always give Claude access to everything inside it. If the connected folder contains `~/.ssh`, for instance, that subfolder stays unreadable and unchangeable, and the same goes for some folders from which other apps launch programs. Trying to add one of them to the session separately won't work. Cowork treats these locations as protected folders.